A developer on an insurance broker's quote-lookup tool writes down the hash of the server's own certificate, intending to hand it to the admin later so the retired signer can be found in a list.

That is the wrong file. For a Claude Enterprise MCP tunnel where you supplied the server certificate, the first replacement step records the fingerprint of the certificate authority (CA), not of the server certificate. Take the `ca.crt` of the CA that signed the `tls.crt` currently deployed, and from its directory run:

```bash
openssl x509 -in ca.crt -noout -fingerprint -sha256 | cut -d= -f2 | tr -d : | tr A-F a-f
```

Record the result. At the end, after the tool-call test passes, an Owner uses this old fingerprint to pick the CA to revoke under **Certificates** on the tunnel's page.